# Code review: an inventory script after upgrading to Anthropic Python SDK 1.2.0

A pull request moves an inventory script to version 1.2.0 (2026-08-27) of the Anthropic Python SDK but leaves this code unchanged:

```python
page = client.beta.files.list()
while page.has_more:
    page = client.beta.files.list(after_id=page.last_id)

for skill in client.beta.skills.list():
    print(skill.display_title, skill.latest_version)
```

**Comment 1: the paging loop uses the old shape.** In 1.2.0, `client.beta.files.list()` began returning `SyncPageCursor[BetaFileMetadata]`, or `AsyncPageCursor[BetaFileMetadata]` in async code. These pages carry `data` and `next_page`, and the method paginates with `page=` and `ids=`. The earlier `SyncPage` and `AsyncPage` results, with `data`, `has_more`, `first_id`, `last_id`, `before_id=` and `after_id=`, were replaced. Iterating the result for auto-pagination did not change, so a plain loop works:

```python
for file in client.beta.files.list():
    print(file)
```

**Comment 2: both Skill fields were renamed.** `BetaSkill` switched to `display_name` from `display_title`, and `create()` takes the new keyword too. `latest_version` became `latest_version_id`. A `BetaSkillVersion` lost its Unix-timestamp `version` field and is addressed by its `skver_…` `id`.

**Comment 3: why a beta namespace changed shape.** The release dropped the dated headers `files-api-2025-04-14` and `skills-2025-10-02` from `client.beta.files` and `client.beta.skills`. These namespaces took on the generally available shapes of `client.files` and `client.skills`, under `Beta`-prefixed type names in `anthropic.types.beta`. A raw HTTP caller that still sent the headers kept getting beta shapes, so its output may not match this script's.

**Comment 4: be careful with the planned cleanup step.** The pull request description proposes calling `client.beta.skills.delete()` next. As of 1.2.0, that call removes a Skill and all of its versions, where earlier it was refused if any version existed. It returns `BetaDeletedSkill`, not `SkillDeleteResponse`.